**When the commerce-agents merchant agent recommends more spend on a campaign, is it assuming my total budget can grow?**

No. The marketing-campaigns skill in anthropics/commerce-agents has Claude treat the total campaign budget as fixed unless the operator, the staff member using the agent, says otherwise. It follows that a recommendation to put more behind one campaign also names the campaign that gets less. Two further rules govern the move. The reallocation has to rest on a measured difference in return between the campaigns, and Claude is told to word it as an expectation.